**Q: Discord plugin for Claude Code: any runtime I need first?**

Yes, Bun. The Discord plugin in Anthropic's `claude-plugins-official` repository connects a Discord bot to Claude Code through an MCP server, and that server runs on Bun. Bun is the one item the plugin's README lists under prerequisites, so have it on your machine before you work through the setup steps. You can install it with this command:

```sh
curl -fsSL https://bun.sh/install | bash
```

Bun's homepage is https://bun.sh.